**API call to check whether a customer is linked?**

*Need a back-end check: is this customer linked to my Claude Platform OAuth app? Endpoint and headers, please.*

Call `GET /v1/user_profiles/{id}` with the customer's user profile ID (`uprof_…`). Put your app's client ID in the `oauth_app_id` query parameter and include the beta header `user-profiles-search-2026-08-30`. Authenticate as your app's operator service account, whose Workload Identity Federation access token is in `ANTHROPIC_AUTH_TOKEN` here (set it only where cURL runs):

```bash
curl "https://api.anthropic.com/v1/user_profiles/uprof_01HV9Z?oauth_app_id=clid_01ABcDeFgHiJkLmNoPqRsTuV" \
  -H "authorization: Bearer $ANTHROPIC_AUTH_TOKEN" \
  -H "anthropic-version: 2026-10-21" \
  -H "anthropic-beta: user-profiles-search-2026-08-30"
```

The answer is in the response's `connection_status.type`, which describes the profile's connection to your app. Claude Platform OAuth is in beta, so the endpoint and its parameters can change.